A fixed income adviser already knows how much spread a client's bond pays over the risk-free curve. What she lacks is a market reference for credit spreads, so that she can tell whether that spread is generous or thin for this type of borrower.

The `/analyze-bond-rv` command in the LSEG Financial Analytics Plugin obtains that reference in its fourth step, with the `credit_curve` tool. The command tells Claude to use it in two stages. First, Claude searches by `country` and `issuerType` to find a curve. Second, it calculates that curve to get the credit spreads. The command then reads the credit curve spread at the maturity matching the bond and subtracts it from the bond's G-spread, its spread over the risk-free curve, to produce the residual spread behind the rich/cheap assessment.